To get full control over his agent's instructions, an engineer named Yusuf replaced the code that assembles the system prompt in Anthropic's Agent SDK workshop (anthropics/agent-sdk-workshop). Since then the main agent does every task itself and never hands work to its helpers.

Those helpers are sub-agents, and in the workshop the model needs to be told to delegate to them. Normally the shared runner takes care of this by automatically adding a "you can delegate to these sub-agents" suffix to the system prompt. Overriding the system prompt assembly, as Yusuf did, can leave that suffix out.

He should check whether his assembled prompt still tells the model that it can delegate, and add that instruction back if it is missing. An explicit request also helps: "Delegate the research to the researcher sub-agent."